**Q: From its name, I take sc-store-designer in the StoreConnect Agent Skills plugin to be the agent for writing templates and styling. Have I got that right?**

No, that work is assigned to `sc-theme-developer`. In the StoreConnect Agent Skills plugin for Claude, `sc-store-designer` is a planning agent intended for a new store or a major redesign. It plans StoreConnect builds and redesigns, coordinates content, data, theme and quality work, and defines a safe implementation sequence. The `sc-theme-developer` agent is the one for storefront theme and frontend work. It implements StoreConnect Liquid templates, theme assets, forms, components, controllers and styling.